# How a Contact Center App Lives Inside the Zoom Client

The Zoom plugin is a partner-built Claude plugin for planning, building and debugging Zoom integrations, kept in the anthropics/knowledge-work-plugins GitHub repository. Among its Contact Center web material is a reference titled "Web Lifecycle and Event Model". It covers four runtimes: the Contact Center App Runtime (Zoom Client), the Web Campaign SDK Runtime, the Video Client Runtime and the Smart Embed Runtime. This passage concerns the first of them.

According to the reference, an app running in the Zoom Client passes through five stages in order. It begins by configuring SDK capabilities. Next it reads the running context, and after that the engagement context and status. The fourth stage is subscribing to events, and the fifth is maintaining engagement-scoped state, meaning state held separately for each engagement.

Two subscriptions are named for the fourth stage: `onEngagementContextChange` and `onEngagementStatusChange`. They match the two things the app read in stage three, context and status. Variable change events are a third subscription, which the reference marks as optional.

The fifth stage connects to the reference's state strategy, which has three rules. All session data is keyed by `engagementId`. Event handlers are kept re-entrant and idempotent: a re-entrant handler can safely be entered again before an earlier call has finished, and an idempotent one leaves the same result when it runs more than once for the same input. Finally, the `end` status is treated as the cleanup boundary, the point at which an engagement's state is cleaned up.